Five questions should be settled before an organization lets Claude use a new Agent Skill (a directory with a `SKILL.md` file). Does it fire for relevant requests and stay quiet otherwise? Does it function by itself? Do the existing Skills still perform once it joins them? Does Claude obey what it says? Are the results right and usable? In order, these questions are the dimensions named triggering accuracy, isolation behavior, coexistence, instruction following, and output quality, and together they form the approval gates for deployment.